**We need hard numbers to decide whether our Claude application is working. Which metrics count, and how do we choose targets without guessing?**

Quantitative success metrics include F1 score, accuracy, precision and recall, according to a reference answer in the evaluation set of the July 2024 Claude Cookbook guide "Retrieval augmented generation". The same reference answer says to base the targets for those metrics on industry benchmarks, prior experiments, AI research or expert knowledge.

You can track more than those four. In the guide's recorded run, the Claude 3.5 Sonnet judge accepted an answer that also listed response time and toxicity, because those additions expanded on the reference without contradicting it.